A newly promoted compliance supervisor has answered every setup question and now faces an empty prompt, unsure what to ask for or what the tool even offers. The cold-start-interview skill of the regulatory-legal plugin, in Anthropic's claude-for-legal repository, plans for this moment. After writing the config, it tells Claude to ask, "Want to see what I can help with?" and, on a yes, to show a tailored, specific list rather than a generic template: checking feeds, diffing a change against policies, tracking open gaps, and tracking comment periods.

The skill's reasoning is that one offer solves two problems: the cold-start problem, where the user doesn't know what to do first, and the value-proposition problem, where the user doesn't know what the plugin can do. Had the supervisor already named a concrete first task during the interview, Claude is told to skip this step.